**From 3600 seconds to a stored expiry time**

3600 seconds, or 1 hour, is how long a refreshed Zoom access token stays valid. Since `Date.now()` counts milliseconds, the number is multiplied by 1000 and added to the current time before it is saved as `token_expiry`. The value arrives in the `expires_in` field of Zoom's refresh response, next to a new `access_token` and a new `refresh_token`. The auto-refresh middleware example in the partner-built Zoom plugin's token-lifecycle guide (anthropics/knowledge-work-plugins) saves all three like this:

```javascript
const now = Date.now();
const { access_token: new_access_token, refresh_token: new_refresh_token, expires_in } = response.data;

await updateUserTokens(userId, {
  access_token: new_access_token,
  refresh_token: new_refresh_token, // NEW refresh token
  token_expiry: now + (expires_in * 1000)
});
```